**Our app uses Claude behind the scenes, and customers never type a prompt to the model. I assumed that keeps us inside the data retention exemption. Does it?**

It doesn't. The exemption lets an internal-use organization with Legacy zero data retention (Legacy ZDR) use supported Covered Models, the Claude models that require retention, under Legacy ZDR. Any product for people outside your company counts as **Customer use**, so it is excluded. That holds whether or not the product is a promptable offering, meaning one where outside users prompt the model and get open-ended responses.

Timing matters here. After the product's organization is set to **Customer use** in the Finish setup step of the Enterprise Frontier Safeguards (beta) application, you can't reverse it yourself. Pick your route first: separate terms, or, with no promptable offering, a request to your account team or support.